`subagents` is a setting of the `multiagent_20261001` type in Claude Managed Agents (beta), and it is enabled by default. Its nested `inline_agents` setting is enabled by default too. Inline agents are agents that the coordinator defines itself, as opposed to those a developer lists in the roster. With both defaults in place, an agent of this type can delegate work to agents of its own definition without any extra configuration.